A solutions engineer has eight names at a hospital-software vendor and can't tell who signs the contract, who tests the product and who might block it. He asks Claude to sort them.

In the account-research skill of the Common Room plugin, from Anthropic's knowledge-work-plugins repository, the buying-committee workflow assigns each known contact to one of five roles: Champion, Economic Buyer, Technical Evaluator, End User or Gatekeeper.

There are two ways a role gets chosen. If the contact has a Spark persona (Spark is one of Common Room's research sources, alongside RoomieAI), Claude is told to use it. If no persona is present, Claude infers the role from the person's title and activity, and must say that the role is inferred. The engineer can then treat the inferred assignments as something to check on his next call.